**Q: Do read-deny globs work in srt on Linux, and will they catch files created after the command starts?**

The globs work, but they are resolved once. On Linux, `denyRead` and `allowRead` in Anthropic Sandbox Runtime (srt) accept the same glob syntax as macOS, and each pattern is expanded to the entries that exist when the command is wrapped. A file that appears later is not covered by that expansion. During expansion, srt lists only directories beneath which the pattern could match, so `certs/*.pem` lists `certs` alone. This example denies reading every `build/` directory under the current directory:

```json
{
  "filesystem": {
    "denyRead": ["**/build/**"]
  }
}
```